The legal-research skill, included in the AI Lawyer plugin for Claude, researches a legal question with AI Lawyer. It reports the answer together with its sources and its limits. The skill is meant for when the user asks what the law says, how a rule usually works, or what the options are in a legal situation.